**Checking a Claude Code skill edit before committing it**

After rewriting part of a skill's instructions, you may want evidence that the new text performs better than the old one before the change is committed. Claude Code users can get that evidence from a blind A/B test that pits the two versions of the skill against each other. The skill-creator plugin provides this test as its version comparison step.